# Worked Example: From One Drift Report to a Standing Review in Claude Cowork

A design-system lead has used Claude Cowork to check the folder `Design-QA / Sprint-42` for drift, the places where screens and pull requests (PRs) depart from the design system. The report is good enough to post on a PR, so he makes it repeatable.

**Saving it as a skill.** He types:

```text
Make what we've done in this task so far into a skill called /drift-review.
```

A few minutes of conversation add his severity thresholds, allowed exceptions, component-to-code mapping and the comment tone his engineers respond to. He reviews the skill and saves it if Claude has not already done so.

**Publishing one link.**

```text
Publish that drift report as an artifact for the design-system channel. Keep a running tally of high-severity items still open.
```

The team now has a single link, refreshed by re-running the skill or by scheduling it.

**Scheduling.** Drift costs least to catch before merge, so he asks for a scheduled task. He could also open Scheduled in the sidebar.

```text
Set up a scheduled task for weekdays at 10am and 4pm: check open PRs labeled "ui" and Design-QA/Sprint-42 for new screens, run /drift-review on each, and draft the drift report as a PR comment or a #design-system post for me to approve.
```

Because the task uses a folder on his computer, the machine has to stay on and awake with the Claude desktop app open.

**Sharing.** The skill now holds his tokens, component map, severity scale and exception list. He shares it with teammates so that every squad gets the same review on every PR and his team stops being the bottleneck for "is this on-system."